During a demo, the developer of a greenhouse-control service in Go hardcoded approval for every action the agent paused on. The service will soon run over weekends with no grower on site.

In Claude Managed Agents, a paused tool call is answered with a confirmation whose `Result` is either Allow or Deny. The pattern for the Anthropic Go SDK begins at Deny and changes only if a function the developer writes returns true. That function may ask a person or apply the developer's own rule, and it should deny when nobody is attending.

```go
func approve(e anthropic.BetaManagedAgentsStreamSessionEventsUnion) bool {
    if !growerOnSite() { // your own check
        return false
    }
    return askGrower(e) // your own prompt
}

result := anthropic.BetaManagedAgentsUserToolConfirmationEventParamsResultDeny
if approve(current) {
    result = anthropic.BetaManagedAgentsUserToolConfirmationEventParamsResultAllow
}
```

Here `current` is the streamed event awaiting a decision. `result` then goes into the confirmation sent through `client.Beta.Sessions.Events.Send`.